**Why would losing thinking blocks hurt the cache more in a tool-heavy agent than in a plain chat?**

It comes down to where the blocks sit. When a thinking block is dropped or cleared on the Claude API, cached messages miss from that block on, while the cached tools and system prompt are kept. Interleaved thinking puts blocks between tool calls, so a strip or a drop can invalidate more of the cache.

```text
User:      Find the failing test and fix it.
Assistant: [thinking 1] [tool_use]
User:      [tool_result]
Assistant: [thinking 2] [tool_use]
User:      [tool_result, cache breakpoint]
```

If `thinking 1` is dropped here, the miss starts at that block, and both tool results come after it. Dropping only `thinking 2` starts the miss later in the messages.